Dynamic filtering, in which Claude runs code to trim fetched content before it reaches the context window, is the reason newer fetch versions lose default eligibility for Legacy ZDR and EFS ZDR (zero data retention). This affects `web_fetch_20260209` onward, and adding `"allowed_callers": ["direct"]` to the tool switches the filtering off. Two further caveats remain: Covered Models have restrictions, and publishers of fetched sites might keep request data such as URLs according to their own policies. With those conditions, Claude's web fetch tool is ZDR eligible and available on all models.